**Worried about the agent's memory edits when I shut down my self-hosted Claude Managed Agents worker (Python). What's the safe way to stop it?**

Cancel the asyncio task that runs `EnvironmentWorker.run()`, and don't kill the process. On cancellation the worker stops the work item it has in flight and uploads changed memory files before exiting. Route both common stop signals to `task.cancel`:

```python
import asyncio
import contextlib
import signal

# inside your async main(), with `worker` already constructed
task = asyncio.create_task(worker.run())
loop = asyncio.get_running_loop()
for signum in (signal.SIGINT, signal.SIGTERM):
    loop.add_signal_handler(signum, task.cancel)
with contextlib.suppress(asyncio.CancelledError):
    await task
```

Awaiting the task keeps your program alive while that cleanup finishes, and `contextlib.suppress(asyncio.CancelledError)` swallows the cancellation exception so the program exits normally.